One retry function serves two models in a museum audio-guide tool: `claude-haiku-4-5-20251001` drafts short exhibit labels and `claude-sonnet-4-6` writes long tour scripts. When a stream drops, the developer needs to know where the text received so far belongs in the next request.

On the Claude Messages API, the placement depends on the model generation. With Claude 4.5 and earlier, the partial response opens a new assistant message. With Claude 4.6 and later, it goes inside a user message that also tells the model to continue. In Python, with `partial` holding the saved text:

```python
# Claude 4.5 and earlier
{"role": "assistant", "content": partial}

# Claude 4.6 and later
{"role": "user", "content": f"Your previous response was interrupted and ended with {partial}. Continue from where you left off."}
```

The function should branch on the model. Neither shape applies to streams using structured outputs or strict tools, which are discarded and re-sent.